# Self-test: interpret a Claude Tag `sources` object

The Claude Tag API (beta, Claude Enterprise organizations only) returns `settings` and `sources` side by side when a Slack channel is read with inherited values. Study this excerpt, then answer the questions.

```json
{
  "settings": {
    "enabled": false,
    "instructions": "Be brief.",
    "model": "claude-opus-5-6",
    "environment_id": null,
    "guest_policy": { "type": "restrict" },
    "reply_mode": null
  },
  "sources": {
    "enabled": {
      "type": "slack_workspace",
      "slack_workspace_id": "slws_011CZkZnWa7xPc3uJfZe5LgT"
    },
    "instructions": [{ "type": "slack_default" }],
    "model": {
      "type": "slack_channel",
      "slack_channel_id": "slch_011CZkZmRt4vNq8sHbYw2KdX"
    },
    "environment_id": { "type": "default" },
    "guest_policy": { "type": "default" },
    "reply_mode": { "type": "default" }
  }
}
```

**1. Which level turned Claude off?** The workspace did. The source for `enabled` has the type `slack_workspace`, and `slack_workspace_id` identifies which workspace.

**2. What is the only value that the channel sets for itself?** The model, `claude-opus-5-6`. Its source is `slack_channel`, with the channel named in `slack_channel_id`.

**3. Where did "Be brief." originate?** In the Slack defaults, the organization-wide values configured in claude.ai. They form one of three levels, together with the workspace and the channel.

**4. Why is the `instructions` source wrapped in an array?** Claude Tag joins the instruction text of every level, so more than one level can contribute. Here only one did.

**5. Did an administrator choose the `restrict` guest policy?** No. The source type `default` shows that no level sets it, so the built-in value appears. The same holds for `environment_id` and `reply_mode`, both `null` here.

**6. Are `default` and `slack_default` interchangeable?** No. `slack_default` points to your organization's claude.ai values, and `default` points to the built-in value.